Accuracy risks in AI analytics can be mitigated by sending each specific type of query to an agent built for that purpose and leaving the overall workflow and the synthesis of results to Claude. Anthropic's enterprise AI transformation guide for retail describes this design in a system that also manages user identity and access controls as it runs natural-language queries. The system is L'Oréal's, and the data it queries is in the company's Beauty Tech Data Platform.